`clls_` and `cse_` are the session identifier forms in the Claude Compliance API: `clls_` for local sessions on users' machines and `cse_` for remote sessions in the cloud. A session ID that is not a well-formed identifier of the kind the endpoint expects returns 400 Bad Request instead of a 404 `not_found_error`.